Two separate questions arise when tuning an agent on a Claude model such as claude-opus-5-6: how carefully should it reason at each step, and how much work may it do over the whole loop of thinking, tool use and output? The Claude API answers the per-step question with the effort parameter. The overall amount is capped by a task budget, a beta feature that complements effort and is set through `task_budget`.